**I have a list of test inputs for an eval. What's the simplest way to get Claude's answer for each one in Python?**

Write one small function that calls the API, then run it over the list. The Claude Cookbook recipe "Building evals" (published March 3, 2024) does this with the Anthropic Python SDK:

```python
from anthropic import Anthropic

client = Anthropic()
MODEL_NAME = "claude-opus-4-8"

def get_completion(messages):
    response = client.messages.create(model=MODEL_NAME, max_tokens=5, messages=messages)
    return response.content[0].text

outputs = [get_completion(build_input_prompt(question["animal_statement"])) for question in eval]
```

Here `eval` is the list of test items, and `build_input_prompt` is your own template function, which turns one item's input into a list of messages. `get_completion` returns the text of the first content block in the response. The value `max_tokens=5` belongs to the recipe's leg-counting task, where each answer is just an integer. Its open-ended eval uses 2048.